Turning on dynamic workflows for a Claude Managed Agents (beta) agent can require a change to its tools in the very same `agents.update()` call. That is the case when the agent has a custom tool named `ant__...`. An update carrying only the `multiagent` change isn't accepted for that agent, because it takes nothing but updates that send a `tools` list free of `ant__` names. Rename the tool or drop it, and send the revised `tools` together with the workflow setting.